A platform engineer is setting up ownership tracking for a plugin marketplace for the first time. There is no record yet of which account stands behind each publisher name, and he suspects a few publishers have already disappeared.

The `owner-liveness-sweep` action in anthropics/claude-plugins-community has a mode for initial adoption called `seed`. It writes a fresh baseline, the `.github/owner-baseline.json` file mapping lowercased owner logins to GitHub account ids, from live results. Owners that don't resolve are handled separately: they are reported but never baselined. So the vanished publishers show up in the findings for him to look at, and the new baseline holds only owners that resolved. Later maintenance of the file uses the other mode, `refresh`.